**First checks when an RTMS bot waits in vain for Zoom**

A Zoom RTMS (Real-Time Media Streams) bot learns its signaling and media WebSocket URLs from the `meeting.rtms_started` webhook, and no polling fallback exists. If that event never reaches the bot, start by confirming that the endpoint uses HTTPS and is publicly accessible. Next, open Event Subscriptions in Zoom Marketplace and make sure `meeting.rtms_started` is turned on. In code, the failure appears as a timeout on this line:

```javascript
const rtmsInfo = await waitForRTMSWebhook(MEETING_UUID);
```

The partner-built Zoom plugin's RTMS Bot guide files this problem under the heading "Webhook Never Arrives".